Finding a receipt, getting the receipt-inbox address, or looking through transactions, account activity and spending trends can all be done from Claude by users of Pliant, a corporate card and spend management platform. These tasks fall under the Receipts and Spending features of the Pliant connector, which is listed in the Claude marketplace.